**Setting up a workspace and the Enterprise Frontier Safeguards card shows storage options. Can I leave the sealed data on Anthropic's storage and skip the bucket?**

You can't. A workspace on the **Enterprise Frontier Safeguards** card has two storage settings, **Sealed Safety Data storage** and **Safety Case and Transcript storage**. The first one decides where Anthropic sends Sealed Safety Data, which is prompts, responses, and model reasoning encrypted in Anthropic's format.

**Sealed Safety Data storage** is required, and the only choice it offers is your own storage, so you need a bucket in your own cloud account. Enterprise Frontier Safeguards is in beta.